**`invalid_client` and `invalid_scope` compared**

`invalid_client` and `invalid_scope` point to different faults in a Linked billing refresh at `auth.claude.com` (Claude Platform OAuth, a Beta Service). The first says that your client assertion, the JWT that authenticates your app, failed. The second says that the request included a `scope` parameter or that `billing:attribution` is no longer on your app. Neither revokes anything, and the same holds for `invalid_request`, which calls for correcting the request. After the fix, send the refresh again with the same refresh token.